`This server (Java MCP SDK 0.17.0 or older) rejected Claude Code's elicitation capability` is a Claude Code command-line error about an MCP (Model Context Protocol) server. It identifies the server as one built on Java MCP SDK version 0.17.0 or an earlier version, and it states that the server turned down the elicitation capability of Claude Code.